**My `Cargo.toml` has had `anthropic` at 0.0.x for ages. That's just an early release of Anthropic's own SDK, right?**

No. The 0.0.x versions of `anthropic` are a community crate with its own, different interface. Anthropic's official Rust SDK for the Claude API (in beta) begins at version 0.1.0, so code written for it won't match 0.0.x.

Watch for Cargo choosing 0.0.x when you add the crate. That happens when the toolchain, or the `rust-version` declared by the project, is too old; the official SDK requires Rust 1.94.1 or later. Remove the crate, update whichever is outdated, then add it back:

```bash
cargo remove anthropic
# update the toolchain or rust-version
cargo add anthropic
```